**Contacting the Claude Support team about Okta SSO**

The Claude Support team is the contact for problems with Okta single sign-on (SSO) setup on Team plans, Enterprise plans, and Console organizations. A request to Support about such a problem should include two items: the organization's domain, and a screenshot of the Okta SAML configuration, meaning the SAML settings of the app created for Claude in Okta.